Subsection 8.3.5, Adverse Event Reporting, in Anthropic's clinical-trial-protocol skill divides duties between participants and study sites. Participants are instructed to report all new symptoms, health problems or changes in health status immediately, and they receive a wallet card with a 24/7 contact number. Sites document every adverse event (AE) in the participant's medical record, which serves as source documentation, and record it in the electronic Case Report Form (eCRF). The timeframe given for the site is within 24 hours of becoming aware of the AE.